**I want my Python app to approve or refuse each tool Claude tries to use. Where does that logic go in the Claude Agent SDK?**

Write an async function and pass it as the `can_use_tool` option of `ClaudeAgentOptions`, then hand those options to `ClaudeSDKClient`. Your function returns either an allow result or a deny result for the tool call.

```python
import asyncio
from claude_agent_sdk import ClaudeSDKClient, ClaudeAgentOptions
from claude_agent_sdk.types import PermissionResultAllow


async def custom_permission_handler(tool_name, input_data, context):
    return PermissionResultAllow(updated_input=input_data)


async def main():
    options = ClaudeAgentOptions(can_use_tool=custom_permission_handler)
    async with ClaudeSDKClient(options=options) as client:
        await client.query("Update the system config file")
        async for message in client.receive_response():
            print(message)


asyncio.run(main())
```

Watch out for `allowed_tools`, the option that lists tools to auto-approve. Any tool you want your handler to gate must stay out of that list, because allow rules approve a call before `can_use_tool` gets to run.